**`/resume` missing from the slash menu in an SSH remote session**

`/resume` lists saved sessions on the host in a Claude Desktop SSH remote session so that the user can continue one. If the command is absent from the slash menu, check three things. The device must have the Claude Desktop version that `/resume` requires. The device must send requests straight to Amazon Bedrock. On a version before 18.19841.0, the user must also be in a new session and must not have sent a message yet.